If an admin misconfigures a setting while deploying Claude Desktop through AWS, Google Cloud, or Microsoft Foundry, routing still stays on Claude. Anthropic's announcement of June 22, 2026 says that GovCloud is included in this protection. The feature responsible for it is called the model guard.